Which skills prompt a user for setup in Anthropic's corporate-legal plugin (repository anthropics/claude-for-legal) changes when a module is turned on or off. The four modules are M&A, Board & Secretary, Public Company and Entity Management, and the practice profile tracks their state under Active modules. A separate setting affects diligence materiality and the scope of disclosure schedules, with a choice of conservative, middle or aggressive. The profile calls that setting Risk posture, and the `/corporate-legal:customize` skill lists both groups among the things a user can adjust.